Delete a Telemetry Destination can be called on the Claude API with curl at `api.anthropic.com`. The command sets the method to DELETE, places the destination's `tdst_...` ID in the URL through `$DESTINATION_ID`, and authenticates by sending the API key as a Bearer token in the `Authorization` header. A deleted destination can't be restored.

```bash
curl https://api.anthropic.com/v1/organizations/telemetry_destinations/$DESTINATION_ID \
    -X DELETE \
    -H 'anthropic-version: 2026-10-21' \
    -H "Authorization: Bearer $ANTHROPIC_API_KEY"
```